`model`, `max_tokens` and `messages` make up a minimal Claude Messages API request body for a `curl` call authenticated with an `ant` CLI access token. In this body, `model` is `claude-opus-5-6`, `max_tokens` is 256, and `messages` holds one entry whose `role` is `user` and whose `content` is `hi`. The JSON is handed to `curl` with `-d`:

```bash
-d '{
  "model": "claude-opus-5-6",
  "max_tokens": 256,
  "messages": [{"role": "user", "content": "hi"}]
}'
```